Paul Smith, Chief Commercial Officer of Anthropic, commented on Style Advisor, the AI stylist J.Crew built with Claude and launched on November 12, 2026. He said that J.Crew's team "used a frontier model to build the experience and faster, more efficient models to run it, so customers get quick answers that stay true to the brand's styling."